**Where can my agents' sandboxes live if I reach Claude Managed Agents through my Google Cloud project?**

You have two choices on Claude Models on Google Cloud (Anthropic managed): cloud sandboxes and self-hosted sandboxes. Both are in beta. Claude Managed Agents as a whole, sessions included, is available through this offering, which is the Claude API run by Anthropic with access and billing handled by Google Cloud. One caution applies if you lean toward hosting sandboxes yourself. The offering's "Features not supported" list has entries on memory stores and on workers, and anyone planning to use self-hosted sandboxes should read those two entries first.